**Q: Brand Voice plugin: which platform matters most for discovery?**

Notion. The search-strategies reference in the discover-brand skill of Tribe AI's Brand Voice plugin labels Notion the "Primary Discovery Engine" and calls it the most valuable single search endpoint. The reason it gives is that Notion AI Search federates across connected sources, meaning that a query also returns results from other tools linked to Notion. The connected sources it names are Google Drive, SharePoint, OneDrive, Slack, Jira and Teams. A single search for "brand voice" in Notion can therefore cover several platforms at once, provided those platforms are connected to Notion.